# Decision Guide: Does the Dash0 Plugin Fit Your Claude Code Setup?

Three questions show whether the Dash0 plugin matches a need. The answers below follow the plugin's description in the Claude plugin marketplace on claude.com, which credits Dash0 as its maker.

**Is Claude Code the thing you want to observe?**
The plugin's subject is the Claude Code session. It supplies observability for those sessions, that is, a view of what happened in them, and it does so through OpenTelemetry (OTel), an open standard for telemetry data.

**Is the information you need among what it captures?**
Match your question about a session to the captured data:

| You want to see | The plugin captures |
|---|---|
| Which tools were called | Tool calls |
| Calls made to the large language model | LLM invocations |
| How many tokens were consumed | Token usage |
| What went wrong | Errors |

Each of these is recorded in the form of OTel traces, a trace being a record of the operations in a unit of work.

**Can your backend receive the data?**
The backend is the system to which telemetry is sent. If you use Dash0, the plugin can deliver its telemetry there. If you run a different backend, check whether it is OpenTelemetry-compatible, because the listing says that any such backend can be the destination. Installing a plugin made by Dash0 does not tie the traces to Dash0 as their only recipient.

When all three answers are yes, the plugin's described scope covers the need: Claude Code sessions, four kinds of captured data, and a choice of OpenTelemetry destination.